Marking the mean and median on a distribution plot takes two `ax.axvline` calls, a red dashed line for the mean and a green dashed one for the median, each with its number in the legend label:

```python
mean_val = df['value'].mean()
median_val = df['value'].median()
ax.axvline(mean_val, color='red', linestyle='--', linewidth=1.5, label=f'Mean: {mean_val:,.1f}')
ax.axvline(median_val, color='green', linestyle='--', linewidth=1.5, label=f'Median: {median_val:,.1f}')
```

They are overlaid on an `ax.hist` plot made with `bins=30`, `edgecolor='white'` and `alpha=0.8`. This is how the data-visualization skill in Anthropic's Data Analyst plugin (anthropics/knowledge-work-plugins) builds its histogram.